**Why Anthropic wrote a guide to scaling agentic coding**

Anthropic's guide on scaling agentic coding across an organization, published on claude.com, is summed up by its opening line: "How to transform your engineering organization with Claude Code, from pilot to production." Claude Code is the guide's named example of an agentic coding tool, and the guide's purpose is to share best practices for rolling out such tools across an organization.

The foreword begins with a claim about timing. Looking back over the year before it was written, it says that agentic coding tools like Claude Code had become "table stakes" for engineers, an expression for the minimum needed to take part. It also describes the tools as a "force multiplier," something that increases what the same people can accomplish, and says this holds for organizations of all sizes.

From that premise the foreword draws what it calls a critical question for technical leaders: "How do you scale agentic coding tools from a handful of early adopters to an entire engineering organization?" The question assumes that a few engineers already use the tools, and it asks how use spreads from that small group to everyone else in engineering.

The guide names two origins for its advice. One is insight from Anthropic's Applied AI team. The other is the set of lessons learned from Anthropic's customers.